A sponsor's operations lead is adding hospitals in Spain and Germany to a trial and wants to know what the protocol's privacy text should gain.

The clinical-trial-protocol skill in Anthropic's anthropics/life-sciences repository calls for compliance with the General Data Protection Regulation (GDPR) when a study has EU participants or sites. Section 10.3 asks for a Data Processing Agreement between the sponsor and the sites. It lists participant rights of access, rectification, erasure (the right to be forgotten), data portability and restriction of processing.

The legal basis for processing is participant consent and legal obligations, meaning regulatory requirements. The protocol specifies a retention period, which per ICH-GCP is a minimum of 2 years after last approval, or longer per regulations. A Data Protection Officer is appointed if required, so she has to determine whether that condition applies.